**Q: New to the Anthropic Python SDK here. I've got a folder with my SKILL.md in it. How do I upload it as a Skill from code?**

Call `client.skills.create`, and use the `files_from_dir` helper from `anthropic.lib` to pass in the folder:

```python
import anthropic
from anthropic.lib import files_from_dir

client = anthropic.Anthropic()

skill = client.skills.create(
    display_name="Status Report Generator",
    files=files_from_dir("status-report-skill"),
)

print(skill.id)
```

Here `display_name` labels the Skill, and `"status-report-skill"` is the folder that contains `SKILL.md`, the instruction file at the core of every Skill. Swap in your own name and folder.

The value to hold on to is `skill.id`. A Skill is uploaded once to your workspace, and future Claude API requests reference it by that ID.